CAD stays closed when a quoted price is countered. The new figures are worked out from what was stored with the quote for each operation, such as the rung on the hours ladder, the cutting data basis and the low, expected and high setup and run values. That stored data is the operation record, and re-deriving price counters from it is a rule of quote-build, a skill in Claude for Manufacturing.